**Does leaving the old `files-api-2025-04-14` header on my Claude Files API requests change what I get back about expiry? I'd assumed it was harmless to keep in my Go client.**

It does change the response. A Files API request that sends the older `files-api-2025-04-14` beta header gets the file's expiry value back only when an expiry has been set. In the Anthropic Go SDK, that value is the `ExpiresAt` field of the file metadata.

The Files API is out of beta, so remove the header and call `client.Files` without one, on Go SDK 1.65.0 or later. `ExpiresAt` is the zero `time.Time` for a file with no expiry, and it holds the expiry time for a file uploaded with `ExpiresInSeconds`.